Teams that use GrowthBook for feature flags, experiments and product analytics can find a plugin dedicated to that work in the Claude plugin marketplace. The listing presents it as covering the whole lifecycle of those three areas through domain skills, with skill groups for flag management, dependency tracing, experiment design and flag discovery. The plugin is called GrowthBook Skills.